Complex, long-running work, including tasks with approval steps, was the focus of the agents that early access customers built and tested on Amazon Bedrock with Claude. Anthropic named four of those customers when it announced the public preview of Claude Managed Agents for Amazon Bedrock: KnowBe4, Nomura Research Institute, Ripple and Above Security.